ROE and ROA are the two return ratios in the formula reference of the comps-analysis skill, which Anthropic publishes in its financial-services repository to help Claude build comparable company analyses. Both start from net income:

```excel
ROE = Net Income / Shareholders' Equity
ROA = Net Income / Total Assets
```

ROE (return on equity) sets net income against shareholders' equity, and ROA (return on assets) sets it against total assets.